A logistics company runs its dispatch assistant on Claude, and its platform team scripts infrastructure changes in Python. The team wants to tell Anthropic about a planned Google Cloud Storage bucket from code instead of filling in a dialog.

The Admin API handles this for customer-owned storage, the Enterprise Frontier Safeguards (beta) feature that holds a workspace's Sealed Safety Data in your own bucket. The Python SDK call `client.beta.organization.external_storage.create` registers the bucket and creates an External Storage, Anthropic's record of it:

```python
client = anthropic.Anthropic()

storage = client.beta.organization.external_storage.create(
    display_name="Claude retention",
    provider_config={
        "type": "gcp",
        "project_number": "123456789012",
        "bucket_name": "acme-claude-retention",
        "region": "us-east5",
    },
)

print(f"id: {storage.id}")
print(f"status: {storage.status.type}")
```

`display_name` sits at the top level, and the Google Cloud details go inside `provider_config`. Later setup steps need `storage.id`, while `storage.status.type` reports the record's status.